A bureau's accountant downloads a spending CSV from the admin portal and finds it far higher than the cost her developer pulled for the bureau by script. The bureau shares a billing account with three other organizations.

The CSV came from the **Credit burndown** chart on the Claude for Government Analytics page. That chart and its CSV file count the spend of all organizations on the billing account together, apart from deactivated ones. The script calls the Analytics API (beta) with a key from the organization admin portal, and such a key reads only its own organization.

To check the bureau's API totals, she compares them with the Analytics page's **Breakdown** tab, which matches the API for the same UTC days. To pull the other organizations' figures the same way, someone creates an admin API key in each.